**Q: Our firm keeps its files in Dropbox, and I was told Anthropic's Claude for Financial Advisors plugin prefers Google Drive. Would we have to move everything?**

No. Claude for Financial Advisors, Anthropic's plugin of ready-to-run advisor workflows for Claude Cowork, ships a connector for each of four example document stores, meaning the places where a firm keeps its files:

- Google Drive
- Box
- Dropbox
- Microsoft 365

Any one of the four can be the firm's document store, so Dropbox can fill that role for you. Google Drive happens to come first, but the plugin's file `partials/connectors/storage-examples.md` states that the list "gives examples, not a preference."